The Claude SMB Trainer Program is an Anthropic initiative to bring Claude workshops to small and medium-sized business communities across the United States. Anthropic launched it after the Claude SMB Tour showed that owners were excited and empowered by AI but lacked the resources and community to adopt it at scale. In a September 10, 2026 article, Anthropic said the program would kick off with two sessions, in San Francisco and New York City, giving community and AI partner organizations tools to help others with AI fluency best practices, inspired by its SMB-focused course, and hands-on learning.